# Server startup and stored credentials after an upgrade from an old release

When self-hosted Claude Managed Agents moves to 0.20.0 from 0.15.0 or earlier, the new server can refuse to start for two reasons tied to those old releases. One is a setting that must be removed, and the other is a setting that must be added.

## The setting to remove

Deployments coming from 0.15.0 or earlier may still have `inference.attribution` or its variable form, `CMA_INFERENCE__ATTRIBUTION`. The server doesn't start until it's deleted. In releases after 0.15.0, each model call to the Claude API includes the session, agent, and environment IDs.

## The setting to add

Deployments coming from 0.14.0 or earlier meet a second rule: the server needs an encryption key to start. The key is set through `CMA_STORE__CREDENTIALS_ENCRYPTION_KEY`, one of the database settings.

Setting the key doesn't finish the job for a deployment that never had one. Its stored credentials stay unusable until this command runs after the upgrade:

```bash
cma-server reseal
```

## Which rules apply to which release

The requirements accumulate as the starting release gets older.

| Starting release | Delete the attribution setting | Encryption key | Extra reading |
| --- | --- | --- | --- |
| 0.15.0 | Yes, if present | No change at this step | None at this step |
| 0.13.0 through 0.14.0 | Yes, if present | Required, plus `cma-server reseal` if there was none | None at this step |
| Earlier than 0.13.0 | Yes, if present | Required, plus `cma-server reseal` if there was none | `CHANGELOG.md` in the 0.13.0 archive |

A deployment on 0.14.0 or earlier therefore makes the changes listed for 0.15.0 as well as its own.